When designs or code need auditing for WCAG 2.1 AA compliance, Claude draws on a skill called `accessibility-review`. Planning, conducting or synthesizing interviews, surveys and usability testing brings in `user-research`. Producing comprehensive handoff documentation for developers from a design relies on `design-handoff`. None of the three is invoked with a slash command, since skills are knowledge that Claude applies on its own where relevant. They belong to the Design plugin in the GitHub repository `anthropics/knowledge-work-plugins`.